An empty page, or one shorter than the `limit` you asked for, doesn't mean you have reached the end when listing user profiles on Claude Platform. Suppose you are gathering the profiles that Anthropic has restricted or banned and a response comes back with none: more may still follow. Stopping at that point could miss profiles. Continue fetching pages, and stop only once the response has `next_page` equal to `null`.